**Our middleware removes all thinking before each request, including the one that returns tool results. Should that request be treated differently?**

It should. A tool call is open when Claude has produced a `tool_use` block and is waiting for your `tool_result`. During that time, send back the thinking from the turn that made the call, so that Claude finishes the round with its reasoning.

On models with preserved thinking, such as Claude Opus 5.6 and Claude Sonnet 5.6, leaving out older thinking is permitted, though Claude loses the reasoning you omit. Have the middleware spare the turn with the open call. Include its thinking block even when the text is empty, because the block's `signature` holds the reasoning, encrypted.